**Q: My QuickDesign ad shows a sneaker that's sort of like mine but clearly isn't mine. I described it pretty carefully in the prompt! What went wrong?**

The description itself is the likely cause. The QuickDesign skill, which covers nano-banana-2 and Seedance 2.0 R2V, says that words such as "beige sneaker with suede toe and ripstop body" make the model paint a generic sneaker that fits them. Stitching pattern, sole color, lace weave and brand-specific silhouette details are all interpolated, which the skill counts as a failure for UGC (user-generated content) product ads. Pass the product photo as the second `--reference-image`, labeled `@Image2`, and prompt: "render the held shoe to match @Image2 exactly — replicate textures, stitching, sole color, lace pattern. Do not invent details." According to the skill, the model then copies pixels rather than imagining.